# Decision guide: Haiku models and the Claude advisor tool

The advisor tool (type `advisor_20260301`) is a beta feature on the Claude API, Claude Platform on AWS and Claude Models on Google Cloud (Anthropic managed). A faster, lower-cost executor model does the task and consults an advisor model for a plan. In general an advisor has to match or exceed the capability of two models, the executor and Claude Sonnet 4.6, and each executor has its own exact list.

**If Claude Haiku 5.5 is your executor.** `claude-haiku-5-5` suits high-volume, latency-sensitive tasks such as classification, extraction and routing. Choose among 15 advisors:

- Mythos and Fable: 5.2, 5.1 and 5 of each
- Opus: 5.6, 5.5, 5, 4.8 and 4.7
- Sonnet: 5.6, 5.5 and 5
- Haiku: 5.5

Opus 4.6 and Sonnet 4.6 are unavailable. A Claude Sonnet 5 (`claude-sonnet-5`) executor has exactly the same 15 choices.

**If Claude Haiku 4.5 is your executor.** You have the widest choice, 17 advisors: the 15 above plus Opus 4.6 and Sonnet 4.6. A Claude Sonnet 4.6 (`claude-sonnet-4-6`) executor shares that set. An agent that upgrades from Haiku 4.5 to Haiku 5.5 therefore needs a new advisor when its current one is Opus 4.6 or Sonnet 4.6.

**If you want a Haiku model as the advisor.** Only Haiku 5.5 qualifies, and it serves five executors: Haiku 5.5, Sonnet 5, Opus 4.6, Sonnet 4.6 and Haiku 4.5.

**If you planned to have Haiku 4.5 advise.** Pick another model. Haiku 4.5 works solely as an executor, and no executor accepts it as advisor, not even another Haiku 4.5.